**Catching missing GitHub access before a Claude Code cloud review starts**

When the GitHub account linked to a Claude account had no access to a repository, a pull request review used to fail only after its cloud session began. Claude Code moved that discovery earlier on August 27, 2026, in version 2.1.248: access was verified ahead of launch, and the user was told how to resolve the problem. The command that gained this check was `/ultrareview <PR#>`.